**Help desk reply: limiting an MCP server to one team when it sits behind a Claude Enterprise MCP tunnel**

*Request:* "Only the warehouse team should use our inventory MCP server from Claude. Where do I set that? Also, once I give Anthropic our OAuth client secret, is it hidden by the tunnel's encryption?"

*Reply:*

Set the limit on the inventory server itself. A route, the path along which your proxy forwards tunnel requests to a server, can be called by Claude on behalf of any member. Restricting which members use a server is done by restricting access on that server.

Start by requiring OAuth there, as the MCP authorization specification lays out, and find out whether you must also set up OAuth sign-in through the tunnel. Neither part of the path does this work for you. The tunnel doesn't authenticate to MCP servers, and the proxy doesn't authenticate its caller. A script running inside your own network could reach the inventory server simply by reaching the proxy.

On the secret, the answer depends on the hop. The tunnel's TLS session encrypts only the stretch from Anthropic to your proxy. Anthropic's content delivery network (CDN) carries traffic on that stretch too, and as long as it only forwards or logs, the requests and their credentials are unreadable to it there. The stretch between a member's app and Anthropic is outside the session. The CDN can read tool arguments and tool results on it, and it can read a credential that you send to Anthropic. An OAuth client secret is such a credential, and so is a token for your MCP server.